**Q: Total beginner here. I want an Agent Skill for our BigQuery analyses, but I'm staring at an empty file. How do I work out what goes in it?**

Start without the Skill. Work through one analysis with Claude using normal prompting. Along the way you'll naturally supply context, explain preferences and share procedural knowledge, so notice what information you provide repeatedly.

Once the task is done, pick out the context that would be useful for similar future tasks. For a BigQuery analysis, that might be:

- table names
- field definitions
- filtering rules, such as "always exclude test accounts"
- common query patterns

That reusable pattern is the raw material. You can then ask the same Claude instance to turn it into a Skill.